A script that manages an Anthropic organization's invites or workspaces with an API key has two key types to pick from. One is scoped to the organization and linked to a user or service account. For the other, an organization admin opens the Claude Console and creates an Admin API key, whose value begins with `sk-ant-admin`. Either one reaches most Admin API endpoints, though not the OAuth-only ones. A workspace-scoped key is unsuitable here, since it works only on `GET /v1/organizations/me`.